`mcp__plugin_myplug_database__query` shows how underscores divide the name of an MCP (Model Context Protocol) tool in a Claude Code plugin. The plugin is `myplug` and the server is `database`, joined by one underscore; two underscores then introduce the tool, `query`. This custom-plugin example comes from the tool-usage reference in the plugin-dev toolkit, which pairs it with an Asana plugin whose server is also named `asana`:

```
mcp__plugin_myplug_database__query
mcp__plugin_asana_asana__asana_create_task
```